Mariam was debugging a failing database connection with Claude Code and let Claude read her project's `.env` file. Later she wondered whether the password she saw scroll past had ended up stored anywhere.

It had. Claude Code saves each session as a transcript, a file at `~/.claude/projects/<project>/<session>.jsonl`. When a tool reads a `.env` file, or a command prints a credential, the value is written into that transcript. Claude Code does not encrypt transcripts or prompt history at rest, so the text sits on disk as plaintext. The operating system's file permissions are the only protection these files have.

For Mariam, this means the password is now in the `.jsonl` file for that session, readable by anything her OS permissions allow to open the file.